**Q: Doesn't `interrupt()` on `ClaudeSDKClient` wipe whatever the old task had queued up? I figured I'd be starting from an empty stream afterward.**

No. In the Python Agent SDK (`claude-agent-sdk`), `ClaudeSDKClient.interrupt()` sends a stop signal and leaves the message buffer alone. Any messages the interrupted task already produced stay in the stream, and that includes its `ResultMessage`, the message at which `receive_response()` stops. You must consume those leftovers with `receive_response()` before you can read the response to a new query.

Inside your `async with ClaudeSDKClient() as client:` block, the drain looks like this:

```python
await client.interrupt()

# Leftover messages from the interrupted task, ending with its ResultMessage
async for message in client.receive_response():
    print(message)
```

After that loop finishes, send the next `client.query(...)` and read its reply with a fresh `receive_response()` loop. `interrupt()` only works in streaming mode.